**Q: I only have time to change one thing about how I use Claude Code. Better prompts? More sessions? What pays off most?**

Add verification. The Claude Code team at Anthropic ranks it as the single most impactful of its workflow tips, and its advice is that anyone who adopts only one practice should make it this one. Verification means giving Claude a way to check its own output. The team's other tips cover parallel execution, planning, automation and customization, and it suggests experimenting with those because everyone's setup is different. When you must pick one change, though, pick the way for Claude to check what it produced.